**`go get` for the Anthropic Go SDK and OpenTelemetry**

`go get github.com/anthropics/anthropic-sdk-go/v2@latest` fetches the latest Anthropic Go SDK, the starting point for OpenTelemetry tracing in Go.

```bash
go get github.com/anthropics/anthropic-sdk-go/v2@latest
```

If the application doesn't use the OpenTelemetry SDK yet, a second `go get` installs it with a console exporter, which serves to print spans in the next setup step:

```bash
go get go.opentelemetry.io/otel/sdk go.opentelemetry.io/otel/exporters/stdout/stdouttrace
```